**The STARTTLS error: `the server does not offer the upgrade`**

`the server does not offer the upgrade` is how a self-hosted Claude Managed Agents server reports that the mail server, on the port it was given, doesn't offer STARTTLS. The message is in the server log, and the `check-mail` command shows it as well. Two fixes are possible: switch to a port that offers STARTTLS, or switch to a mail server that does. Finish by restarting the Managed Agents server.